**Getting connector sign-up enabled right at app approval**

A team that wants Claude to offer sign-up to connector users with no gap after app approval can have the connectors reviewed along with the OAuth app. The route carries one condition: the Claude sign-in button on your login page must be ready for everyone when approval lands, because Anthropic may switch on the **Continue with Claude** dialog box right then. When the Claude Console offers this route during publishing, it is labeled **Include your connectors**. Signing in with Claude is in beta.